**Our dashboard only displays Claude Enterprise invites and never changes them. Is there a dedicated invites scope, and what does the Python look like?**

Invite reads fall under `read:members`, the same scope that member `GET` endpoints use. It covers both the list, `GET /v1/organizations/invites`, and a lookup by ID, `GET /v1/organizations/invites/{invite_id}`. With the Anthropic Python SDK, iterate over the list in a `for` loop and call `retrieve` for a single invite:

```python
client = anthropic.Anthropic()

for invite in client.organization.invites.list(limit=20):
    print(f"{invite.id}: {invite.email} ({invite.status})")

invite = client.organization.invites.retrieve("invite_01QrStUvWxYzAbCdEfGhIj")
print(invite.status)
```

An Enterprise Admin API key with the read-only `read:org_audit` scope can call these `GET` endpoints too. The dashboard has no need for `write:members`.